**What Claude Platform's refusals and fallback examples contain**

Claude Platform's refusals and fallback examples present refusal handling and fallback in use, with a sample and its result. Fallback here means another model taking a refused request. The examples cover:

- Retrying a refused request on another model.
- Streaming a response with server-side fallback.
- Recovering from a rejected fallback credit retry.
- Retrying refused batch requests.

The cookbook guide "Classifier fallback and billing for Claude Fable 5" is listed with them.